The charter of the MCP Financial Services Interest Group (FSIG) lists three discussion topics: auditability and operational control, data lineage and citation, and data handling. They are illustrative examples of subjects relevant to Model Context Protocol (MCP) adoption in financial services, not predefined deliverables. The list is not exhaustive and will evolve based on community interest.